**Our security lead says to attach a customer-managed key to EFS "for now" and revisit next quarter. Reasonable?**

"For now" doesn't apply here, because attaching the key is permanent. With Enterprise Frontier Safeguards (EFS, in beta on Claude Platform), a customer-managed key is optional, so you can decline it, but once an Organization Admin attaches one in the Claude Console, the step can't be undone.

Two side effects belong in the decision. Attaching the key can permanently turn on Access Transparency, the feature that records Anthropic personnel access to the data it covers. It also turns off some features, so find out what changes with a key before the Organization Admin proceeds.